A web developer notices that his Claude Code sessions compact much sooner than he planned. A warning quotes the value from his shell profile and contains this wording:

```text
reads as <N> tokens, so Claude Code treats it as the 100k minimum
```

The warning is about `CLAUDE_CODE_AUTO_COMPACT_WINDOW`, the environment variable that sets how full the context window can get before Claude Code compacts. His number came out below the minimum, so the session isn't using it. It runs with 100,000 tokens or the model's context window, whichever is smaller.

He had written `200`, thinking in thousands, but the variable reads an unsuffixed number as plain tokens. The repair is a value of at least `100000`:

```bash
export CLAUDE_CODE_AUTO_COMPACT_WINDOW=200000
```

On v2.1.304 or later, `200k` expresses the same size.